Developers who want best practices for bringing Claude Code into a workflow that they already use, and who want to see it working with real-world codebases, can find both in one Anthropic technical session. That session pairs the integration guidance and a live demonstration with an account of Claude Code's origin story and of the development process behind it. Cat Wu, Boris Cherny and Cal Rueb of Anthropic are its featured speakers. Anthropic offers the session on demand as the "Claude Code Live" webinar.